A property manager notices that his Tuesday maintenance summary from Claude has stopped arriving, while his Friday rent recap still shows up. He created both in Dispatch, which has since turned off for his account, and his instinct is to recreate the pair right away.

He should look before he rebuilds. Scheduled tasks created in Dispatch that are still on the user's computer stop running when Dispatch turns off for the account. Tasks that had already moved to the cloud keep running, which would account for the Friday recap continuing.

To check, he clicks "Scheduled" in Claude's left sidebar and reviews the tasks and their upcoming and past runs. Only a task that has actually stopped needs to be set up again as a Claude Cowork scheduled task.